**Q: Claude Desktop just offered to make a skill out of something I do every week, and another time it paused its reply over a plugin suggestion. What's going on?**

Both came with Claude Desktop v20.10192.0 (2026-12-29) for third-party (3P) deployments. The release added an offer from Claude to turn steps that you often repeat into a skill. The offer didn't appear where `skillCreationEnabled` was `false`.

The pause is tied to plugin suggestions. When Claude suggested a plugin, its reply waited up to ten minutes for you to choose Add or Not now. If you added the plugin, the reply could then use that plugin's skills.